**Questions and answers: cleanup and upkeep for Zoom Contact Center SDK apps**

The answers below reflect the Contact Center 5-Minute Preflight Runbook in the partner-built Zoom plugin, a Claude plugin in Anthropic's knowledge-work-plugins repository on GitHub.

*Does calling `endChat` release the service?*
It does not. The runbook treats `endChat`, `endVideo` and `endScheduledCallback` as end actions and says that an end action differs from service release.

*What else does cleanup require?*
The app should apply the cleanup that is specific to its platform. The runbook's examples are `logout`/`logoff` and the release/uninitialize APIs.

*Is there an extra duty on iOS?*
Yes. An iOS integration should pass its app lifecycle callbacks on to `ZoomCCInterface`. The runbook names `appDidBecomeActive` and `appWillTerminate` as examples, and its list is not exhaustive.

*When does Zoom enforce minimum SDK versions?*
According to the runbook, Zoom does so quarterly, on the first weekend of February, May, August and November.

*Why look at the documentation again before shipping?*
The runbook warns that naming and signatures can drift. For that reason it tells developers to re-check both the docs and the changelog before each release.